Extended, the second event in Anthropic's Code with Claude developer series, was scheduled for the day after the main event in each city. San Francisco had Code with Claude on May 6 and Extended on May 7. London had them on May 19 and May 20, and Tokyo on June 10 and June 11.